**Enabling a plugin whose skill has the same name as yours**

You already have a `deploy` skill in a project's `.claude/skills/`, and you enable a Claude Code plugin that also provides a skill called `deploy`. No choice between them is needed, since Claude Code loads the two side by side. The same is true when your skill is at the enterprise, personal, nested, or added-directory location. The reason is namespacing: a plugin's skills are invoked with the plugin's name in front, as `/plugin-name:skill-name`.